**Glossary: identities and containers for an EFS platform on Amazon Bedrock**

**Enterprise Frontier Safeguards (EFS).** An arrangement that keeps retained prompts and responses in storage that the customer controls.

**Platform and end customer.** A platform is a company that serves Claude to its own customers through Amazon Bedrock. Those customers are its end customers.

**User profile.** The record in the platform's Anthropic organization that identifies one end customer to Anthropic. End customers get one whether or not they use EFS.

**Attestation.** A part of user profile creation that a platform skips in one case: when the end customer won't use EFS, the profile is created without it.

**Project.** A Bedrock project in the platform's AWS account that isolates one EFS end customer and is linked to that customer's user profile. It is the Amazon Bedrock counterpart of a Claude Platform workspace with EFS on, so an instruction written for such a workspace applies to the end customer's project.

**End customer without EFS.** A customer whom the platform can still serve, with less setup: a user profile made with no attestation, and no project at all. If this customer's requests are retained, Amazon stores and reviews them.

**Request without a project.** The Amazon Bedrock counterpart of using a Claude Platform workspace without EFS. No second kind of project stands in for that workspace; the platform leaves the project out of the request. Amazon handles storage and review of any such request that is retained. One caution applies to EFS customers: a request that names no project can be served without EFS and with no error, so their requests must name both the project and its linked user profile.